Priya, a new developer at a small events company, opened a long list of Zoom permission strings and could not tell why the same endpoint appeared several times with slightly different names. The granular OAuth scopes reference, `skills/oauth/references/granular-scopes.md` in the partner-built Zoom plugin of anthropics/knowledge-work-plugins, explains the layout by example. It maps each Zoom Meeting API endpoint to granular scopes, the permission strings an app needs to call that endpoint. The names follow the pattern `product:action:resource`, and variants add `:admin` or `:master` at the end. The endpoint for getting a meeting summary shows all three forms:

```
meeting:read:summary
meeting:read:summary:admin
meeting:read:summary:master
```

Here `meeting` is the product, `read` the action and `summary` the resource. Once Priya saw that, the repeated rows made sense as one scope in different variants.